Code Review and Claude Ship are two pull request features that Anthropic describes on its Claude Code product page. Code Review checks pull requests for bugs. Claude Ship, which is in beta, helps get pull requests ready to merge. Anthropic states both with the same condition: they are for Team and Enterprise plans using GitHub.